**Experiment plan: changing components in the agent-sdk-workshop Chief of Staff agent**

*Setting.* In the Chief of Staff breakout of Anthropic's agent-sdk-workshop, an agent writes briefings and drafts for a mock startup CEO. Edits happen in `config.py`, which exposes two levers: the system prompt and the selection of components. Components are the tools the agent can call and the sub-agents it can delegate to. This plan covers the component lever only.

*Baseline.* Out of the box, the tools are `schedule`, `knowledge` and `memory`, and the sub-agents are `summarizer` and `writer`. The `verifier` sub-agent is absent from this starting config.

*Experiments suggested by the workshop.*

| Change | Question to answer |
|---|---|
| Add `verifier` | Does the agent notice when it is about to put something in a briefing that contradicts the documents? |
| Remove `memory` | How much worse does it get at remembering the executive's stated preferences from one run to the next? |
| Remove every sub-agent | Do the drafts get messier once delegation to `writer` is impossible? |

*Reading the results.* Each row is an open question, so the answer comes from running the agent and inspecting what it produced. For the `verifier` row, hold the briefing up against the mock documents and look for conflicts. The `memory` row concerns behavior between runs, so it needs at least two: one where a preference is stated and a later one where it should apply. For the last row, put a draft written with sub-agents next to one written without them.